**Q: Before I ship: can I promise my team that fallback models always get a try when Claude declines, now that we use message threads?**

Not on a Claude Opus 5.6 or Claude Sonnet 5.6 thread. With message threads (the Messages API beta that keeps a conversation on the server, header `message-threads-2026-08-12`) on those two models, the API might skip the server-side fallback models and hand you the refusal. No error is raised, so error monitoring won't reveal the skip, even though you sent `fallbacks`.

When you need the fallback models tried, send the full conversation from your own copy without the `thread` field. If a tool runner drives the loop and uses a thread, turn the thread off. Don't continue from a response with `stop_reason: "refusal"`.